**Q: I'm a GC, not a day-to-day litigator. Is the litigation-legal plugin meant for me too, or only for my litigation counsel?**

It is meant for you as well. The README for Anthropic's Litigation Counsel Plugin (litigation-legal, in anthropics/claude-for-legal) names three roles. General counsel (GCs) use it for quick status on the portfolio and for a deep dive on any one matter. Associate GCs and Deputy GCs use it for portfolio oversight and board reporting rollups. In-house litigation counsel use all of it: intake, triage, status, history and briefings. Your litigators would therefore cover the full range, while your primary use is status and single-matter depth.